**My app runs its own `get_inventory` function when Claude asks for it. Would I pay the same way if I used something like web search?**

Not quite, because the two are different kinds of tool. Your function is a client-side tool, and a request that uses it is priced like any other Claude API request. You pay for all input tokens sent to the model, including what is in the `tools` parameter, and for the output tokens the model generates.

Web search is a server-side tool. Those same two token charges apply, and a third part can join them: usage-based pricing specific to the tool. Web search, for example, charges per search performed. Only server-side tools can incur that third kind of charge.